Augmenting human expertise rather than replacing it, with people kept in the loop, is the principle that Anthropic's case study places at the center of one foundation's work with AI. In practice, that means a financial review tool that standardizes analysis while leaving the funding decision to staff. Nick Cain, Vice President of Strategy & Innovation, put it this way: "We do not position or expect the tool to be used as the deciding factor." The tool is Grant Guardian, which runs on Claude, and the organization behind it is the Patrick J. McGovern Foundation (PJMF).